One omission produces two unlike 400 errors in Claude API on-demand compaction, a beta feature. Asking for the summary fails with a message that spells out what the `compaction` parameter requires. Sending the signed summary block back in a later turn fails less helpfully, with a validation error that rejects `compaction` as a content block type and says nothing of the real cause. Both are cured by adding the same beta header to the summary request and to each request holding the block: `compact-2026-09-04`.